A manufacturing firm has hundreds of equipment manuals, and Lena has been asked to let technicians question them through Claude on Vertex AI. She currently hunts for the relevant pages herself and pastes them into each prompt.

Fetching relevant passages for a model to answer from is called Retrieval Augmented Generation, or RAG, and it is the title of a module in the Claude Academy course "Claude with Google Cloud's Vertex AI". Lena would start with text chunking strategies and text embeddings, then see the full RAG flow and a lesson on implementing it. The second half of the module adds BM25 lexical search, a multi-index RAG pipeline, reranking results and contextual retrieval. "Quiz on Retrieval Augmented Generation" closes it.